**Q: Vybit Notifications plugin for Claude: exact tool names for working with notification endpoints?**

On the Vybit notification platform an endpoint is called a vybit, and the plugin's listing in the Claude marketplace opens its tool list with six tools for them:

```
vybit_list
vybit_get
vybit_create
vybit_update
vybit_delete
vybit_trigger
```

All six use the singular prefix `vybit_`, including `vybit_list`. They line up with the listing's description of the plugin, which says that Claude can create and manage vybits and trigger push notifications with custom sounds. The plugin lists other tools as well, for public vybits, subscriptions, sounds and logs.